**Changing or hiding the attribution on Claude Code commits**

To replace the text that Claude Code adds to your git commits, or to remove it, edit the `commit` string inside the `attribution` object of a user, project, local, or managed settings file. Whatever you write there becomes the attribution, including any git trailers, as in `"Generated with AI\n\nCo-Authored-By: AI <ai@example.com>"`. Leaving the string empty hides it:

```json
{
  "attribution": {
    "commit": ""
  }
}
```

The key's full name is `attribution.commit`. Once it is set, Claude Code ignores the deprecated `includeCoAuthoredBy` setting.